/setup is a command in the Testing plugin from the Claude marketplace, which connects Claude to Kobiton, a mobile testing platform. The command fetches Kobiton credentials from the authenticated MCP server. It then writes those credentials to the file ~/.kobiton/.credentials. The plugin's other command, /doctor, includes credentials among the things it checks.

```
/setup
```